The docx-js.md tutorial in the docx skill of Anthropic's Resume Generator demo has a firm rule about line breaks in the `docx` library: never use `\n`. Each line must be its own `Paragraph` element that contains its own `TextRun`, the class that holds a run of text.

```javascript
// Wrong
new TextRun("Line 1\nLine 2")

// Correct
new Paragraph({ children: [new TextRun("Line 1")] }),
new Paragraph({ children: [new TextRun("Line 2")] })
```